**I've seen both `google-cloud` and `google_cloud` written for Claude's Rust library. One of them has to be a typo, doesn't it?**

Neither is a typo, because they name two different things. In the Anthropic Rust SDK (in beta), both belong to Claude Models on Google Cloud (Anthropic managed). The hyphenated form is the Cargo feature, which you turn on from the command line:

```bash
cargo add anthropic --features google-cloud
```

The form with the underscore is the module, which you import in Rust code:

```rust
use anthropic::platforms::google_cloud;
```

So the hyphen goes with Cargo and the underscore goes after `anthropic::platforms`. The Google managed offering is a separate platform, and there both the feature and the module are called `vertex`.